Because a developer's iOS or macOS app can be installed by anyone, requests made straight from the device don't inherit the organization's special permissions on the Claude API. Such an app gets no relaxed safeguards and can't call special-access models, Claude Mythos models among them, even where the Cyber Verification Program or a similar program granted that access to the organization. What remains open is every Claude model offered to all customers. This rule governs apps authenticated with App Attest.